**Linking records in TRES, then pushing them to the ERP**

Closing an invoice or bill against a blockchain transaction involves one write that links the records and an optional second write that sends the transaction to the ERP, such as Xero, QuickBooks Online or NetSuite. The TRES Finance plugin's `tres-invoice-bill-matching` skill gives the sync its own confirmation, because it is visible in the ERP and harder to undo than the match. The linking of a sub-transaction to an invoice or bill is performed by `matchApAr`, and the push to the ERP by `syncSpecificTransactions`:

```graphql
mutation Sync($txIds: [String]!, $entityType: String!) {
  syncSpecificTransactions(transactionIds: $txIds, entitySourceType: $entityType) { status }
}
```